**Q: Who on the customer's side should get the enrollment link? One customer has no Anthropic account set up as an organization, and another says Anthropic approved them already.**

On Claude Platform, you create the enrollment link for the end customer's user profile, and only an admin of that customer's Anthropic organization can apply for zero data retention (ZDR), so the link needs to reach an admin. Your first customer, which has no organization, creates one from the link. Your second customer, if Anthropic already approved it, links the user profile and doesn't apply again. Before creating a link, send the customer the guide to applying from a vendor's link so that they can gather what the application asks for.